Ten points of cache reads were lost when Anthropic added either of two levers to its long triage agent on Claude Sonnet 5: the share of prompt tokens served from the prompt cache went from 95% to 85% over the whole run. The two levers were context editing and the prune. An equal share did not mean an equal bill, as the prune cost 39% less than the baseline while context editing cost 4% more. Within the pruned runs, requests right after a task boundary read 89% from the cache, and all others read 81%.